# Checklist: before a Claude Cowork PRD goes to design review

When Claude Cowork drafts a PRD (product requirements document) after interviewing you, it fills any gaps in your answers with reasonable guesses. Unchecked guesses are what design review catches, so the draft needs a pass from you first.

**In the prompt**

- Ask Cowork to call out goals and non-goals. A non-goal records something the team chose not to do, and in review it carries as much weight as a goal. Writing both down keeps the scope honest.
- Ask it to flag every open question "for design review". The phrase assigns each unresolved item a clear next owner, so the questions do not sit in a list nobody picks up.
- Add "flag anything you're not confident about". The marked spots show where your review should begin.

**In the draft**

- Start with the passages Cowork flagged as uncertain.
- Compare the goals and non-goals with what you said in the interview. An item you never mentioned may be a guess.
- Go through the flagged open questions one at a time and confirm that each is something you really left open.
- Fix anything that the draft presents as decided but that you did not decide.

Once those corrections are made, send the PRD to design review.